Customers of a 3D-printing shop ask the assistant how a part will look, and the shop's remote rendering service can draw a preview. The developer has been uploading previews elsewhere and passing links, and wants the picture to come back from the tool directly.

On the Claude Messages API, the MCP connector (beta) calls tools on remote Model Context Protocol servers, and one version of it handles images. Send `mcp-client-2026-11-21` as the only MCP beta header; in the Python SDK that is:

```python
betas=["mcp-client-2026-11-21"]
```

Neither `mcp-client-2026-09-15` nor `mcp-client-2025-11-20` supports images from tools. The newest header is not a guarantee either, because the API leaves some images out, so the shop's interface needs to cope with a missing preview. An image also reaches Claude before application code can inspect it and may carry text meant to steer Claude, so connect only trusted servers.